**Q: Will the litigation-legal portfolio rollup warn me if a serious matter has no outside firm on it, or if a log entry is incomplete?**

It checks for both. In the `/portfolio-status` skill from Anthropic's claude-for-legal repository, the anomaly rule called "High-risk uncovered" fires on this condition:

```
risk in [high, critical] and outside_counsel.firm == null
```

Those matters appear under "High/critical risk without outside counsel" in the report. A separate "Missing fields" rule fires when any required field in a matter's log entry is null. The required fields are `risk`, `materiality`, `status`, `opened` and `conflicts.status`, and the report lists each gap as the matter's slug followed by the field that is missing.